Minutes instead of two to three weeks is the change in launch time for a new store language that Anthropic's case study reports. Once a merchant switches a language on, automatic translation covers products, collections, metafields, URLs, search engine metadata and internal linking, and nobody needs to verify links or check content completeness by hand. The result belongs to Reversia, a Shopify translation platform that was then running Claude Sonnet 4.6 as its main model.